A ski rental booking site followed the sample for sending a user to Claude to sign in, and its developer now needs a version for people who arrive while adding the site's connector. Signing in with Claude is in beta, so parameters can change.

In the connector flow, the server has already saved Claude's incoming authorization request under a new random value. The sign-in request that it sends to `auth.claude.com` then departs from the standard one in five places:

- The redirect URI points to the site's authorization server.
- `state` is the random value, replacing the one that the sample creates.
- The `nonce` and code verifier are stored under the random value.
- No value from Claude's request is reused.
- `scope` leaves out `offline_access`, because a new sign-in with it can end the product's refresh token for that person.